**Q: I've got a 60,000-token manual and I'm using `contextualized_embed()` without auto chunking. Does it fit in one go?**

No. Voyage AI's contextualized chunk embedding models, `voyage-context-4` and `voyage-context-3`, which produce chunk-level vectors that capture full document context, have two different limits depending on one setting:

- With `enable_auto_chunking` set to `true`, the limit is 120,000 tokens.
- Otherwise, the total number of tokens across all inputs can't exceed 32,000.

The smaller figure is a combined total, so it counts all of your inputs added together and not each one separately. A 60,000-token manual is over the 32,000 cap but within 120,000, so it fits once you set `enable_auto_chunking` to `true`.